# Questions and Answers: Evaluating the Meeting.ai Connector for Claude

**What benefit does Meeting.ai claim?**
Its Claude marketplace listing says that meeting notes, supplied as context, let Claude get things done accurately from what was decided in the user's meetings.

**What sort of work does the listing suggest?**
Most of its examples build on past decisions. A user might ask for a pre-meeting briefing that finds an earlier decision, a summary of the last meeting's decisions and action items, a slide made from a standup meeting's decision, or a follow-up email for a client meeting that covers decisions, owners and next steps.

**Can Claude arrange note-taking for an online call?**
Yes. A user can tell Claude to send the Meeting.ai notetaker into an online meeting, for instance a Google Meet, where it takes notes. A subscription plan is required for this.

**Which tools deal with meetings?**
Ten tools carry the meetings prefix: `meetings_create`, `meetings_export`, `meetings_notes`, `meetings_search`, `meetings_share`, `meetings_stop`, `meetings_tag`, `meetings_transcript`, `meetings_transcript_search` and `meetings_update_notes`.

**Does the connector cover anything beyond meetings?**
It has three smaller groups of tools. For contacts there are `contacts_search` and `contacts_update`. The drive tools are `drive_rename`, `drive_search` and `drive_tag`. The workspace pair consists of `workspace_list` and `workspace_set_active`.